**Five mistaken beliefs about Anthropic's analytics APIs, corrected**

*"Any admin key reaches any analytics endpoint."* A Console Admin API key, recognizable by its `sk-ant-admin01-...` prefix, cannot call the Claude Enterprise Analytics API. That API takes an Analytics API key, meaning an Enterprise Admin API key that was created in claude.ai and carries the `read:analytics` scope.

*"An Analytics API key is good for one API only."* It also works with the Usage and Cost Analytics API. Its reach does have a limit: Admin API endpoints, such as the ones for members and invites, require an Enterprise Admin API key with other scopes.

*"The Claude Code Analytics API is a piece of the Claude Enterprise Analytics API."* They share a place under the Admin API reference and remain two separate APIs. A company that uses both the Claude Platform and Claude Enterprise can hold one key of each type and read each API for its own data.

*"The Claude Enterprise Analytics API is legacy."* The label applies to four endpoints under `/v1/organizations/analytics/`: `usage_report`, `cost_report`, `user_usage_report` and `user_cost_report`. They remain supported, but new integrations should get token usage and cost from the Usage and Cost Analytics API, which serves Claude Console and Claude Enterprise organizations alike. The remaining endpoints are not legacy.

*"Seeing adoption data requires code, and the analytics APIs double as an audit trail."* Engagement and adoption data can be viewed in the product itself, on the Analytics dashboard in claude.ai (https://claude.ai/analytics/activity). Governance and auditing use cases belong to the Compliance API, which is the place for individual user actions, raw activity events and conversation content.